A developer unpacks the new archive for a board-game publisher's rules-checking agent and notices that the folder layout has shifted. Her hand-written extra file for Docker Compose, carried along since 0.14.0, refers to `./bin` and to a service that the new release names differently.

Upgrading self-hosted Claude Managed Agents on Docker Compose from 0.15.0 or earlier moves the Compose files one level down, into `compose`. If you added your own Compose files, two things in them must change:

| Item in your own Compose files | Old | New |
| --- | --- | --- |
| Relative paths (example) | `./bin` | `../bin` |
| The server's service | `cma-onprem` | `cma-server` |

Make the edits in the new release's copies, or the server can't find your files. Container paths under `/etc` and `/run` also change from `cma-onprem` to `cma-server`.